**Limited network access and setup script installs in Claude Code**

**Limited** is the default network access level of a Claude Code cloud environment. With **Allow package managers** checked, it covers common package registries, including npm, PyPI, RubyGems, and crates.io, so package installs in the setup script can reach them. Under the **None** level, registry installs fail unless they use a network secret stored in the environment.